**We run ads on several platforms, and each one counts conversions its own way. What does the attribution skill in Automations.app's Ads Reporting & Optimization plugin have Claude do about that?**

The skill is called ads-attribution, and it gives Claude two instructions. First, Claude records the attribution window and the attribution model for each platform individually. Second, it keeps five kinds of figure apart: clicks, views, modeled results, conversions by interaction date, and conversions by conversion date. The last two are listed as distinct items, so conversions dated by the ad interaction and conversions dated by the conversion itself are treated as separate numbers. The plugin is made by Automations.app, and its skills are read-only.